In the Claude Messages API, multilingual support is always on. The term refers to Claude's handling of input and output in many languages, and a developer does nothing to enable it. This Python SDK request to `claude-opus-5-6` turns no feature on and only states the response language in the system prompt:

```python
client = anthropic.Anthropic()

message = client.messages.create(
    model="claude-opus-5-6",
    max_tokens=1024,
    system="Always respond in French, regardless of the language the user writes in.",
    messages=[{"role": "user", "content": "How do I reset my password?"}],
)

print(message.content)
```